Braintrust, an AI-powered recruiting platform that uses Claude, matches candidates with job opportunities for its clients. Anthropic's case study of the company reports one measure of the quality of those matches: close to 90% of hires came from matches that were rated as good or great. The case study lists this among the results Braintrust achieved with Claude.